"Does the reviewing model know our house rules and what the search already returned?" asks a developer of a library book-recommendation agent, who has been pasting a summary into every message just in case.

With Claude's advisor tool (beta, header `advisor-tool-2026-03-01`), the advisor model that the executor, or working model, consults receives a transcript containing:

- the application's system prompt,
- the tool definitions,
- earlier turns and tool results,
- the executor's text so far in the current turn.

House rules in the system prompt and past catalog searches are therefore already visible to it, though the executor's thinking blocks might not be.

Seeing a tool definition doesn't let the advisor use it. The advisor runs without tools and without context management, under its own system prompt supplied by Anthropic. It can suggest another catalog search, but the executor has to make that call.